Anthropic's On-Call Kit (anthropics/oncall-kit) performs no auto-mitigation. Its agent is read-only toward every system it monitors, with no allowlist to widen, and its only outputs are messages, log entries, the opt-in weather report page, proposed PRs and pages. A diagnosis may end with a paste-ready flag-ramp plan or an opened revert PR, but executing either is a human act, after which Claude verifies that the metric lands back at baseline. Automated mitigation must be built outside the kit as its own system, with its own review and named owner.